**I set the cloud region for inference. Is that all there is to data residency for Claude Desktop on Bedrock or Google Cloud's Agent Platform?**

The region is only one of three factors for Claude Desktop on third-party (3P), the mode that runs inference through your chosen provider. First is the cloud region you select for inference, and on Amazon Bedrock the prefix of the inference profile counts as well. Second is the physical location of the user's device, because conversations are persisted there. Third is the physical location of any SSH remote session host, a remote machine that runs Claude Code sessions; it sends that session's inference requests and stores its conversation. A laptop or remote host located elsewhere holds conversation data in that location regardless of the region you picked.